For a cost forecast, the developer of a solar-panel layout tool assumes that every piece of Claude's past reasoning in a request is charged, whichever model handles the turn. Sessions begin on Claude Sonnet 5.6 and sometimes move to Claude Opus 5.6 or Claude Opus 5.5.

The assumption is half right. Under preserved thinking, billing depends on whether the model can use a thinking block, the reasoning that your code sends back from an earlier turn. Usable blocks stay in context and are billed as input. A block that the new model can't read is dropped for that request and isn't billed.

Claude Opus 5.6 reads Claude Sonnet 5.6's blocks, so the forecast should count them as input after that switch. Claude Opus 5.5 can't read them, so that switch adds no charge for those blocks, and Claude Opus 5.5 answers without that reasoning.